**Zero data retention status line for the advisor tool**

For zero data retention, the advisor tool carries the status "Eligible (restrictions apply to Covered Models)". This beta Claude Platform tool has an executor model consult a higher-intelligence advisor model mid-generation. Whatever the advisor writes is delivered to the caller in the API response, and nothing is stored server-side afterward. Covered Models, for example Claude Opus 5.6, need 30-day data retention unless the organization qualifies to use them with zero data retention.